While porting a concert-ticketing helpdesk from PHP to Go, a developer needs to keep one log line: how many prompt tokens the Claude API reused on each request. The spelling copied from the old code is not the one the new language uses.

That number is the cache-read token count from prompt caching, the tokens served from cache on this request. Each Claude SDK exposes it in its own style:

| SDK language | Access |
|---|---|
| PHP | `$message->usage->cacheReadInputTokens` |
| Go, C# | `resp.Usage.CacheReadInputTokens` |
| Java | `.usage().cacheReadInputTokens()` |
| Python, TypeScript, Ruby, Rust | `response.usage.cache_read_input_tokens` |

For this port, `$message->usage->cacheReadInputTokens` becomes `resp.Usage.CacheReadInputTokens`. A later move to C# would keep the Go spelling, Java would call methods, and Python, TypeScript, Ruby or Rust would use the snake_case name.